Two people discussing the latency of a Claude API application can quote the same abbreviation and mean different waits. One stops the timer at the very first token, even if it is thinking. The other stops it at the first output that follows thinking, which is time to first visible output. Checking the timing code or the logs settles which was measured. The abbreviation that carries both meanings is "TTFT".